**Setup log: connecting an Okta-authenticated workload to the Claude API**

Goal: have a reporting job authenticate through Workload Identity Federation, which exchanges a JWT from our identity provider for a short-lived Anthropic access token.

**09:05.** Opened the Workload identity page in the Claude Console (`platform.claude.com/keys/workload-identity`) and selected **Connect workload**. This wizard builds the federation issuer (our registered provider), the service account (the job's non-human identity), and the federation rule (the link between the two) in a single flow, then tests the connection end to end. The Admin API can manage these resources programmatically, but the guided flow suits one job.

**09:07.** The provider tiles are GitHub Actions, AWS, Google Cloud, Microsoft Entra ID, and Kubernetes. Each of those prefills the issuer URL pattern and the match fields that the provider's JWTs support. Okta has no tile of its own. Other standards-compliant providers, such as Okta or SPIFFE, go through **Custom OIDC**, so I chose that.

**09:15.** Entered the issuer configuration, match conditions, and resource names. The form arrived with `oauth_scope=workspace:developer` and `token_lifetime_seconds=600`. Both can be changed, and I kept them. Note for anyone scripting this later: the API default is different, and a request that leaves out `token_lifetime_seconds` gets 3,600 seconds.

**09:20.** Resources created. The wizard now listens for 15 minutes for a successful token exchange from the job.

**09:35.** The job's deploy ran late and the window closed with no exchange. Nothing was removed; the issuer, service account, and rule persist.

**10:10.** Reran the test from the federation rule's detail page, triggered the job, and the exchange succeeded.